**How an organization moves up on the Claude API**

Reaching certain thresholds while using the Claude API raises an organization's standing automatically. The thing that rises is called the usage tier, and the automatic increase runs from Tier 1 to Tier 4. Because the rate limit depends on this tier, a team that is still at Tier 1 is not fixed there: continued API use that meets the thresholds is what advances the organization to the next tier.